Samuel, a cloud administrator, checks his Claude Code configurations by scanning logs for complaints about unknown models, and he treats silence as a pass. His teams run on Amazon Bedrock, Google Cloud's Agent Platform and Microsoft Foundry, all with provider-specific model IDs.

Silence is expected for provider IDs that Claude Code resolves to a model it recognizes. It doesn't write the `[claude-code:unrecognized_model]` line for Bedrock `us.anthropic.claude-...` IDs, Agent Platform IDs with an `@` version suffix, or Foundry deployment names that contain a Claude model ID, when they resolve that way. For an Amazon Bedrock application inference profile ARN, Claude Code checks the model behind the ARN rather than the ARN itself.

His check has a gap, though. Claude Code also writes no line for an ARN it can't resolve, such as a mistyped one. A log without the line doesn't show that Samuel entered an ARN correctly.